**Q: We run Claude Code on the self-hosted runner. Our repo defines an agent called `Explore` with tight tool and turn limits, and since upgrading those limits seem to be ignored. What changed?**

You hit a breaking change in Claude Code 2.1.349 (December 16, 2026). On the self-hosted runner, that release changed sessions without workspace trust to ignore a repository's agent when it is named like a built-in agent, and `Explore` is one such name. The agent's tool and turn limits were ignored along with it, so don't count on them applying in those sessions. The fix is to rename your repository's agent to something that doesn't match a built-in agent's name.